# Calling Claude from a Rust logistics service

A developer maintains a parcel-routing backend in Rust and wants Claude to summarize delivery exceptions. Her first attempt assembles JSON strings by hand and picks fields out of untyped responses, so a misspelled key shows up only when the service runs.

The Anthropic Rust SDK is a better fit. It is a library that gives Rust applications access to the Claude API. Calls are async, so she awaits them in async code. Every request and every response has a type: she builds a `MessageCreateParams` value for the request and gets back a typed message.

The Rust SDK is in beta. Until version 1.0, a minor release can include breaking changes, so she should expect that upgrading across minor versions may require edits to her routing service, and she should rebuild and test after each upgrade.